"We went from failing half our examples to passing nearly all of them," reads the draft announcement for a houseplant care assistant built on the Claude API. Those examples are the ones the developer studied while rewriting the prompt.

The `/claude-api hillclimb` workflow, which improves an app round by round against a fixed eval, leads with a different number. Cases are split into train, whose failures get read during iteration, and test, whose transcripts stay unopened. The headline states the test score at baseline, the test score at the winning round, a confidence interval for each, and the delta between them. Train improvement appears only as supporting detail, since the changes were shaped by those very cases.

When the run used no split, the whole-set delta is reported instead and labelled **directional**.